# How to find one background session among many in Claude Code

Agent view, which you open with `claude agents`, lists your Claude Code background sessions in groups such as Needs input, Working, and Completed. It is in research preview, and each lookup method below arrived in a specific release, so check your version if one is missing.

## Filter by name or first prompt

Use the `n:<text>` filter, added in v2.1.287. It matches against a session's name or against the first prompt that the session received.

```text
n:flaky
```

While this or any other filter is active, groups that you had collapsed open up to show their matches. The first match is already selected, so pressing `Enter` opens it.

## Search by name with a shortcut

Press `Ctrl+F`, which v2.1.288 introduced for finding sessions by name.

## Hop between groups

Press `Alt+↑` or `Alt+↓` to jump from one group header to the next. These keys also came with v2.1.288. That release made the find shortcut, the group-jump shortcuts, and `Ctrl+R` rebindable.

## Reach a session from the shell

Outside agent view, `claude attach` enters a session's conversation and `claude logs` is addressed to a session in the same way. Version 2.1.290 let both commands accept part of the session's name where an ID would go. For a session whose name contains "flaky":

```bash
claude attach flaky
claude logs flaky
```

On a version older than 2.1.290, pass the session ID to these commands.